**Q: Tests written for the blueprint's fictional products won't tell me much about my shop. Do I have to hand-build a test harness for my Claude for commerce agent?**

You don't. The Claude Code plugin bundled with the open-source Claude for commerce blueprint has a command for this:

```
/author-commerce-evals
```

It builds an eval suite, meaning a set of test cases for the agent's behavior, in three parts. You get a runner, a first set of cases written against your own catalog, and a replay gate for CI. The second part answers your worry, since those cases use the products that you actually carry. A related command, `/add-commerce-flow`, writes the first eval cases for any one flow that it adds to an existing agent.